**Claude Tag remembered something wrong. How do I see and fix what it has stored?**

There are two ways to review the memory of Claude Tag, which is Claude working in your Slack channels, and the right one depends on your role.

An Owner in the Claude organization can go to a workspace's or channel's page, open the ⋯ menu, and choose View memory files. From there the Owner can read, edit, or delete the memory store.

You don't need to be an Owner to make a correction, though. Anyone in the channel can curate its memory by asking Claude Tag what it remembers. Keep in mind that memory files and transcripts are separate records, so deleting a memory file doesn't delete transcripts.